**How to check whether allotropy can read an instrument file**

These steps follow the instrument-data-to-allotrope skill in the bio-research plugin of Anthropic's knowledge-work-plugins repository. The skill turns instrument output into Allotrope Simple Model (ASM) data and prefers the native parsers of the allotropy library.

**1. Look for the instrument among the key supported ones.** For cell counting the skill names Vi-CELL BLU, Vi-CELL XR and NucleoCounter, and for spectrophotometry NanoDrop One/Eight/8000 and Lunatic. Plate readers are SoftMax Pro, EnVision, Gen5 and CLARIOstar, while ELISA covers SoftMax Pro, BMG MARS and MSD Workbench. The qPCR entries are QuantStudio and Bio-Rad CFX, and the chromatography entries are Empower and Chromeleon. The complete list, with Vendor enums, is in `references/supported_instruments.md`.

**2. Install the library and print its vendors.**

```bash
pip install allotropy --break-system-packages
```

```python
from allotropy.parser_factory import Vendor

for v in Vendor:
    print(f"{v.name}")
```

Common values include `AGILENT_TAPESTATION_ANALYSIS` (for TapeStation XML), `BECKMAN_VI_CELL_BLU`, `THERMO_FISHER_NANODROP_EIGHT`, `MOLDEV_SOFTMAX_PRO` and `APPBIO_QUANTSTUDIO`.

**3. Do not rely on auto-detection alone.** The detection in `scripts/convert_to_asm.py` handles only a subset of the vendors that allotropy supports. The skill tells Claude to confirm allotropy support for the user's file before turning to manual parsing.

**4. Handle a failed native parse.** If allotropy parsing fails, the skill gives Claude four steps in order: log the error for debugging, fall back to the skill's flexible parser, report the reduced metadata completeness to the user, and suggest exporting a different format from the instrument.